Telling one MCP (Model Context Protocol) task apart from another depends on an identifier that does not collide with others held by the client or server running the tasks. SEP-1686, the 2025-10-20 proposal documenting the experimental tasks feature of the `2025-11-25` specification and now preserved as history, handles this with the task ID, sent as `taskId` in a request's `_meta`. A string value is mandatory. Uniqueness among the receiving party's tasks is a recommendation (SHOULD), and checking an incoming ID against tasks that party already controls is optional (MAY).